To clone a repo into a Claude Managed Agents (beta) session, the platform must know what kind of resource it is, where the repo lives, and which credential grants access. The credential is a GitHub Personal Access Token with repository access, and API responses never return it. These three needs map to the mandatory fields `type` (set to `"github_repository"`), `url` and `authorization_token`. In Python:

```python
import os

resource = {
    "type": "github_repository",
    "url": "https://github.com/owner/repo",
    "authorization_token": os.environ["GITHUB_TOKEN"],
}
```